A research assistant must pass the finished charts to the colleague who will assemble the report, and she wants to know what she will be handing over. Task 4 (Chart Generation) of the initiating-coverage skill, from Anthropic's financial-services repository, delivers exactly one zip file. It holds all 25-35 chart files, named in a numbered pattern, plus an index:

```
[Company]_Charts_[Date].zip
chart_01_description.png
chart_02_description.png
chart_index.txt
```

The index lists the files with their categories and travels inside the zip. The skill tells Claude to deliver only this file, with no completion summaries, separate chart lists or extra documents. Task 5 (Report Assembly) then requires that zip, chart index included, as one of its inputs.